Claude Science, the beta feature that adds scientific research tools to Claude, has a limit in the new version of projects, which is also in beta. It works in projects that are private to the user. It doesn't work yet in shared projects. Claude Science requires a Pro, Max, Ultra, Team or Enterprise plan.